**I asked Claude to turn Arbitrum back on in TRES. What is it supposed to do before it flips anything?**

Under the tres-settings-management skill in the TRES Finance plugin for Claude Code, the "Enable Arbitrum" workflow has Claude take three steps before making a change. It queries `admin { disabledPlatforms }` to confirm that ARBITRUM is actually in the disabled list, shows you "ARBITRUM: Disabled → Enabled", and asks for your approval. Only after you approve is it told to execute the mutation:

```graphql
mutation {
  setPlatformCollectionStatus(
    platformCollectionStatuses: [{platform: ARBITRUM, enabled: true}]
  ) {
    success
  }
}
```

Setting `enabled: true` means the platform will be collected in commits.